Three models on the Claude API are listed as returning safety-classifier refusals through the Messages API without being listed for the same feature in Managed Agents. Such refusals happen when a check on a request or response declines it, and the feature is Available in the Messages API and Beta in Managed Agents. All three models belong to one family: Claude Mythos 5, Claude Mythos 5.1 and Claude Mythos 5.2.